Before sharing a Slack channel where Claude Tag is on, or enabling it in a channel already shared through Slack Connect, an admin should review the access bundles listed on that channel's page and take the channel out of any bundle that shouldn't be used there. The other company effectively gets the channel's instructions and whatever Claude Tag can use in it: its people see the replies and can request help with Claude Tag's connectors. On Enterprise, those requests are blocked by choosing `Only roles with Claude Tag access` for `Who can tag Claude`; the replies remain readable.